One gap after moving Claude Desktop data between computers in Claude for Government calls for a fresh export, because the data was not allowed at the time the first zip file was made. The sign is that the import's final screen says nothing about it. The repair has four steps: an administrator allows the data, you restart the app on the old and the new computer, you export a second time, and you import that new file. This applies to missing local MCP servers.